Most of Helen's conversations with Claude involve long manuscripts she is editing, and she asks about her calendar perhaps once a week. She wants the chat's space to go to chapters and notes, while still being able to check her schedule occasionally.

The option that suits her is **Only when a chat needs them**, found in the **Connectors in new chats** menu under **Settings > Capabilities** on claude.ai or in the Claude desktop app. A connector links Claude to a service such as a calendar and gives it tools, meaning actions it can take there. With this option, Claude looks for a tool at the point when a request calls for one.

Helen gains extra room in the chat for her messages and files. The trade-off appears on the day she asks "What's on my calendar tomorrow afternoon?": Claude may take an additional step before it acts.